# Worked example: preparing a Claude smart report for a renewal meeting

Priya, an Admin at a company on Claude Enterprise with smart reports turned on, has a renewal discussion on Thursday. A blended usage number won't tell the budget owner much, so she wants a per-team view of adoption, cost, and output. A smart report supplies that by showing which kinds of work the sales team does with Claude and what each kind costs at list price.

**Monday morning: a countable question.** While creating the report, Priya adds a custom insight, which is a question Claude answers for every analyzed session so that the report can count the answers. Under **Your custom insights** she clicks "Add custom insight" and names it "Customer-facing output." In **What should Claude look for in each session?** she writes, "Did the session produce material meant for a customer?" The **Answer** choices are "Categories," "Yes or no," and "Scale." She picks "Yes or no" and clicks "Save."

**Keeping the setup.** Marketing needs the same analysis next, so she clicks "Save as template" under **Report template**. The custom template stores her questions and custom insights for future reports.

**Sharing early.** She adds the budget owner as a recipient before the report exists. Pre-sharing works during creation or while a report is generating, and recipients can open it as soon as it's ready with no second round of setup.

**Waiting.** Generation usually takes a few hours and can run longer at busy times, which is why she started on Monday. She gets an email when it finishes, and the report is listed under "Smart reports" in Analytics > Smart reports.

She presents team-level findings only, because smart reports should not be used to evaluate individual performance or make employment decisions.